A school district's IT lead, Marcus, sees two security scans mentioned for one Claude plugin and wants to know whether they looked at the same files. He has been guessing from timestamps.

The Compliance API answers this directly. He lists the activities recorded when an administrator allowed a plugin version despite its scan's verdict, or when that allowance was revoked:

```
GET /v1/compliance/activities?activity_types[]=claude_plugin_security_scan_override_updated
```

Each activity may include a `scan` snapshot, and inside it `content_hash` is a fingerprint of the scanned files. Scans with the same value scanned the same content.

The field can be null, which happens when the scan had not completed or was recorded before fingerprints were kept. A null carries no fingerprint, so Marcus compares only the scans that have a value. The whole `scan` object is null when the version had no scan or its result could not be read.